Scrolling through the sandbox chart's settings, Kwame, a backend developer standing in for an absent administrator, is hunting for the field where he can paste the environment key and the TLS private key.

There is no such field. In the cma-sandboxes Helm chart, from the Kubernetes recipe in the anthropics/anthropic-cli repository, no value holds the environment key or a private key. The chart only takes the names of three objects that must already be in the target namespace: the environment Secret, the dispatcher's TLS Secret and the CA ConfigMap. It creates none of them.

Kwame makes the three objects first, following the recipe's install guide, and then names them in his values file:

```yaml
environment:
  secretName: <environment Secret name>
tls:
  secretName: <dispatcher TLS Secret name>
  caConfigMap: <CA ConfigMap name>
```